Ngozi, a freelance interior designer on Claude's Pro plan, keeps a notes file where she copies important bits of old chats. Whenever she opens a new chat about a returning client, she digs through the file and pastes in the room sizes and color choices discussed weeks ago.

Claude's chat search can replace that workaround. Users on paid plans (Pro, Max, Ultra, Team and Enterprise) can prompt Claude to search through previous conversations and reference the relevant information in a new chat. Ngozi simply asks, for example, "Search our earlier conversations about the Hartley living room and use those measurements for a rug recommendation." With access to that additional context, Claude does not need her to supply the same information repeatedly. The Free plan is not among the plans listed for this capability.